**Q: How do I fetch the next page of a list in MCP? Do I send a page number?**

You send a cursor instead. In the Model Context Protocol (MCP) 2026-07-28 schema, `PaginatedRequestParams` has an optional `cursor` string, an opaque token marking the current pagination position. When it is present, the server should return results that start after that position. Being opaque, it isn't something to parse or construct as a page number. The `_meta` field, a `RequestMetaObject`, is required alongside it. Params for a list request with a cursor look like this:

```json
{
  "_meta": {
    "io.modelcontextprotocol/protocolVersion": "2026-07-28",
    "io.modelcontextprotocol/clientInfo": {
      "name": "ExampleClient",
      "version": "1.0.0"
    },
    "io.modelcontextprotocol/clientCapabilities": {}
  },
  "cursor": "eyJwYWdlIjogMn0="
}
```